**Default sampling in `2026-10-21` compared with `2023-06-01`**

`2026-10-21`, the Claude API version that removes `temperature`, `top_p` and `top_k`, samples each request with the defaults of those parameters, including a `temperature` of 1.0. This is identical to what a `2023-06-01` request gets when it leaves the three fields out. Claude 4.7 and later models accept only the defaults already, so their sampling is the same on either version.